A presentation editor on a bank's production desk notices a chatty sentence on one slide and uneven spacing on another. The figures are fine, so he wonders how to write up these smaller findings without mixing them together.

In the Deck Check Report template of the ib-check-deck skill (Pitch Agent plugin, Anthropic's anthropics/financial-services repository), wording and layout go in separate sections:

```markdown
## Important Issues

### Language Polish
1. **[Issue type]** (Slide X)
   - Current: "[quoted text]"
   - Suggested: "[replacement]"

## Minor Issues

### Formatting
1. **[Issue type]** (Slide X)
   - [Description and fix]
```

The chatty sentence becomes a Language Polish entry under Important Issues. It gives the issue type, the slide, the current text in quotes and a suggested replacement. The spacing problem becomes a Formatting entry under Minor Issues, which gives the issue type, the slide, and a description and fix.